# Worked example: roles, poolers, and keys for self-hosted Claude Managed Agents

A team runs self-hosted Claude Managed Agents servers on Kubernetes with `store.backend: postgres`. Its `store.database_url` goes through a connection pooler in transaction mode. The servers connect as the role `cma_app`, while `cma_admin` runs the `migrate` command. The team is also rotating the key that encrypts stored credentials. Four questions come up.

**Which connection strings need their own values?** `store.migrate_database_url` and `store.listen_database_url` do. Both copy `store.database_url` when unset, but transaction-mode pooling can't carry the `migrate` command's connection or the one connection that listens for notifications. The third optional string, `store.control_database_url`, serves upkeep work such as the heartbeat and has the same default.

**How does `cma_app` get privileges after `cma_admin` migrates?** The team names the servers' role so that each migration grants it what it needs. Since this deployment is on Kubernetes, the right place is the chart value `migrate.grantTo`, set to `cma_app`. Outside Kubernetes, the setting would be `store.migrate_grant_to`.

**Where does the previous encryption key go during the rotation?** It goes in `CMA_STORE__CREDENTIALS_ENCRYPTION_KEYS_RETIRING`, which holds earlier keys that the server can still use for decryption. The setting, `store.credentials_encryption_keys_retiring`, is environment only, and it depends on `store.credentials_encryption_key` being set.

**Could the team drop the key altogether?** Setting `store.allow_unencrypted_credentials` to `true`, from its default of `false`, lets some servers start without a key and keep credentials in plain text. This team's database has already had a key, so it still needs one. The key is also always required with Docker Compose, when `git.allowed_hostnames` is set, and when OAuth credentials are stored without a secret manager.